A film crew's scheduling assistant keeps one conversation open for the entire shoot, collecting call sheets, location notes and cast changes. To hold the history down, the developer deletes the oldest messages, and decisions from the first week go with them.

Compaction, a beta feature of the Claude API, fits this case. Once input tokens reach the compaction trigger, 150K by default, it summarizes earlier context automatically. The work happens server-side, so the app needs no summarizer of its own. It is available on Fable / Mythos 5/5.1/5.2, Opus 4.6+ and Sonnet 4.6+.

In Python, call `client.beta.messages.create` with `betas=["compact-2026-01-12"]` and `context_management={"edits": [{"type": "compact_20260112"}]}`. The API returns a `compaction` block that must be passed back on later requests, so the assistant appends the whole `response.content` to its history and not just the reply text.